Before shipping an abort switch for a brewery's batch-planning assistant, a developer drafts test cases and realizes she doesn't know the expected result for helpers that aren't actively working.

The switch sends a Claude Managed Agents (beta) `user.interrupt` event naming one session thread, and the outcome depends on that thread's state. Her tests need three cases:

1. A child thread is idle with `end_turn` or `budget_reached`. The interrupt is a no-op.
2. The thread is terminated. The request returns a 400 error, which the switch must handle.
3. A subagent's thread is blocked on `requires_action`. Each pending tool call is closed with an error tool result reading "Tool execution was interrupted before completion. Please retry." The event `session.thread_status_idle` is then re-emitted with `stop_reason: end_turn` directly, and the model is not sampled.